**Goal: turn real Claude traffic into evals. Which tracing partners actually talk about evaluation?**

Five of Anthropic's OpenTelemetry tracing partners mention it in their descriptions:

- **Amazon CloudWatch Omni:** build, observe, evaluate and optimize agents
- **Arize AI:** unified observability and evaluation for AI
- **Databricks:** a unified AI control plane for observability and evaluation
- **Langfuse:** open-source agent observability and evaluation
- **Splunk:** observe, evaluate and secure agents

Check the content mode as well, since it sets whether spans include model prompts and responses. The default, Metadata only, leaves them out. Full content includes them and lets you build evals from real traces. Your observability platform then stores that content under its own access and retention settings. Platforms beyond these five can also receive Claude traces if they accept the OpenTelemetry Protocol (OTLP).